**Design note: control plane and data plane in a PHP service on Claude Managed Agents**

A service built on Managed Agents does two kinds of work, and the recommended design gives each a different owner.

The *control plane* covers creating and updating agents and environments. It belongs to the `ant` CLI. Agents and environments are written down as files, kept in version control, and synced with `ant apply`. Because `model`, `system` and `tools` are properties of the agent object, they are part of the agent definition on this side of the split.

The *data plane* covers starting sessions, and it belongs to the application's PHP code. That code holds a stored agent ID and uses it when it calls `$client->beta->sessions->create`. It has two ways to name the agent. The short form passes the ID alone:

```php
$session = $client->beta->sessions->create(
    agent: $agent->id,
    environmentID: $environment->id,
);
```

The typed form states the agent's version as well as its ID:

```php
$session = $client->beta->sessions->create(
    agent: BetaManagedAgentsAgentParams::with(id: $agent->id, version: $agent->version),
    environmentID: $environment->id,
);
```

In both snippets, `$client` is an `Anthropic\Client`, and `$agent` and `$environment` stand for resources that already exist. In a service that follows this split, their ID and version values would be read from wherever the service stored them.

One data-plane option touches configuration without changing ownership. A session can use the `agent_with_overrides` form of `agent` to substitute its own model, system prompt or tools. The substitution lasts for that session only, so a change meant for all sessions is an agent update and goes through the control plane.